**Automatic caching and connection pooling in Java: which release brought them**

Java developers who want automatic caching, meaning cache control set at the top level, got it on 2026-02-19. A connection pooling option for the client arrived that day too, as did claude-sonnet-4-6, while haiku-3 became deprecated. All four changes shipped together in release 2.15.0 of the Anthropic Java SDK.